The dialog in Kenji's virtual choir app already appears when the conductor asks to record a singer, with a Yes button and a No button. Neither button does anything yet, because he hasn't found how to send the singer's answer back.

In the Zoom Video SDK for Web, participants must consent when individual recording is enabled, and the request arrives as an `individual-recording-change` event with the state 'Ask'. The participant's reply goes through the recording client, the object returned by `client.getRecordingClient()`. The partner-built Zoom plugin in Anthropic's knowledge-work-plugins repository gives both calls in its cloud recording guide:

```javascript
// Accept individual recording
await recordingClient.acceptIndividualRecording();

// Decline individual recording
await recordingClient.declineIndividualRecording();
```

Kenji runs `acceptIndividualRecording()` from the Yes button and `declineIndividualRecording()` from the No button, awaiting each one.